**Q: Our project settings turn off the Artifact tool in Claude Code. I figured I could override that in my local settings file. Will that work?**

No. `enableArtifact` works in one direction across files: a `false` in any settings file turns the Artifact tool off, and no other file can turn it back on. If the project's `.claude/settings.json` contains this, your `.claude/settings.local.json` can't undo it:

```json
{
  "enableArtifact": false
}
```

The same holds when the `false` sits in `~/.claude/settings.json`, the local file, or managed settings. If you come across the older `disableArtifact` key, it is deprecated, and `enableArtifact` is the key to use for turning the Artifact tool off.